A typo crept in when an intern at a knitting-pattern store retyped the deploy command by hand, altering `RoleDigest`. One CloudFormation stack succeeded, but **Test setup** in the Claude Console says that Anthropic could not assume the verify role. The role names aren't fixed ones.

This is Amazon S3 customer-owned storage for Enterprise Frontier Safeguards (EFS, beta). On the successful stack's **Stack info** tab, **Created time** matches the first deploy for this bucket, which allows a clean restart:

1. Delete the stack. Its bucket and KMS key stay behind.
2. Delete that unused bucket.
3. Delete any failed stack bearing the name in the **Connect storage** dialog's command.
4. Run the dialog's command exactly as shown, with the dialog's file.

These deletions apply only when the time matches. An older stack must be left in place, and its `BucketName` output determines the next step.